`global.anthropic.claude-opus-4-6-v1` is a Claude model ID for Amazon Bedrock's `bedrock-runtime` endpoint, built from a base model ID with `global.` placed in front. That prefix selects global cross-region inference. Every other prefix denotes a regional endpoint and is named after its geography, so `jp` stands for Japan and `au` for Australia. Models differ in the endpoint types they offer, so a prefix that one Claude model accepts might not be available for another.